**Version header on invite deletion: required?**

*Do I have to send `anthropic-version` when deleting an org invite? And what value?*

It is optional for this call. The Claude API's Delete Invite endpoint, `DELETE /v1/organizations/invites/{invite_id}`, which deletes a pending organization invite and is among the beta organization endpoints, accepts `anthropic-version` as an optional string header. Anthropic's reference example does include it, with the value `2026-10-21`. To match that example in curl, add the header like this:

```bash
curl https://api.anthropic.com/v1/organizations/invites/$INVITE_ID \
    -X DELETE \
    -H 'anthropic-version: 2026-10-21' \
    -H "Authorization: Bearer $ANTHROPIC_API_KEY"
```